**Q: Any way to see which models my usage is going to in Claude Desktop? We're on a third-party setup.**

Look at the `/usage` card. For third-party (3P) deployments, Claude Desktop v1.18286.0, released on 2026-07-02, added three things to it: a usage breakdown by model family, source attribution, and usage tips. The breakdown by model family is the part that answers your question, because it splits usage according to the family of model involved. If your `/usage` card lacks these additions, check the app version, since they arrived in v1.18286.0.